**Q: Who spoke at the Community general session at Code w/ Claude 2026 Tokyo, and when?**

Boris Cherny of Anthropic was the speaker listed for the Community general session at Code w/ Claude 2026 Tokyo. The agenda scheduled it for 09:30–09:45 Japan Standard Time (JST) on the Founder stage, which made it a 15-minute slot. It began as check-in and breakfast ended, since those ran from 08:30 to 09:30 JST. The next sessions started at 10:00 JST, split across the Founder stage, the Builder stage and a workshop.